In full, DeepResearch Bench II holds 132 research tasks spread over 22 domains, and it grades a research agent's work against binary rubrics derived from experts. Anthropic did not run the whole set. For its measurement on November 3, 2026, it drew a subset of 50 tasks from all of the benchmark's themes, half written in English and half in Chinese. Each setting (a model at one effort level) got one attempt per task and was run 3 times. Every setting used the Messages API with adaptive thinking.